Most traffic from a community-radio archive reaches the Claude API around the clock, but a Sunday job that submits episode descriptions to Message Batches runs from a separate machine. The team restricted its organization to trusted networks on Tuesday and wants to call the rollout finished by evening.

They should keep watching through Sunday. With IP allowlisting (beta), covered API requests from unlisted addresses are rejected, and a job that runs only daily or weekly shows no symptom until its next run. Monitor these jobs, along with all other applications, for 403 `permission_error` responses, and add any address that was missed. Changes can take up to 15 minutes to apply.

A Claude Enterprise organization has an extra check for people: ask users on each network to confirm that they can still open Claude.